An assistant controller at a food distributor has been told by the board to finish the monthly books faster, and he needs concrete proposals. The close-management skill in Anthropic's finance plugin (knowledge-work-plugins repository) lists five ways to shorten the close, right after stating that the critical path determines its minimum duration.

First, automate Level 1 entries. Level 1 is the group of tasks with no dependencies, and the skill names depreciation, prepaid amortization and standard accruals. Second, pre-reconcile accounts during the month, which it calls continuous reconciliation. Third, parallel-process independent reconciliations. Fourth, set clear deadlines with consequences for late submissions. Fifth, use standardized templates to reduce reconciliation prep time. He brings these five to the board as his proposal. The skill does not provide financial advice, and it says qualified financial professionals should review all close activities.